**Claude Sonnet 5 accepts prompts written for its predecessor**

Claude Sonnet 5, available through the Claude API, performs well out of the box on prompts that were authored for Claude Sonnet 4.6. A wholesale rewrite is not a prerequisite for migrating. The model is particularly strong at coding and at agentic tasks. Some behaviors may still call for tuning after the move, such as response length, the effort level and how often the model thinks, but the existing prompt set is a sound starting point.